**I've got hash tile fetching working. Do entry bundles need separate URL-building and error-handling code?**

One implementation serves both. In the Access Transparency transparency log (beta), entry bundles at `/v1/compliance/transparency_log/tile/entries/{index}` use the same addressing, partial form, caching, and errors as hash tiles at `/v1/compliance/transparency_log/tile/{level}/{index}`. The addressing follows the C2SP tlog-tiles specification exactly. Large trees use the `x001/234` index form, and a partial tile, one not yet filled, takes the suffix `.p/{width}`.

The Compliance API answers `400` when a `level`, `index`, or partial-tile width is malformed, which points to a fault in how the path was built. It answers `404` when the position lies beyond the current tree size. A partial path can also return `404` once its tile has filled, and the client then requests the full tile.